Workflow runs in Claude Managed Agents (beta) raise token use, since each of the many agents that a run executes consumes tokens. A run is the background execution of a dynamic workflow, a program the agent writes. Whenever workflows are on, which is the default on the `multiagent_20261001` type (unavailable on Amazon Bedrock), the session should have a budget. The budget's amount is expressed in cents, so "500" means $5.